**My code treats `cache_creation` in the Messages usage report as an integer, like `output_tokens`. Is that wrong?**

Yes. In a Get Messages Usage Report response from the Claude API, `cache_creation` is an object. It divides the input tokens used for cache creation between two fields, `ephemeral_1h_input_tokens` and `ephemeral_5m_input_tokens`:

```json
"cache_creation": {
  "ephemeral_1h_input_tokens": 0,
  "ephemeral_5m_input_tokens": 0
}
```

Read those two nested values in place of a single number. The neighboring fields `uncached_input_tokens`, `cache_read_input_tokens` and `output_tokens` are plain numbers, so `cache_creation` is the token field that needs different handling. The endpoint, `GET /v1/organizations/usage_report/messages`, is part of the legacy Usage and Cost API, and new integrations should use `GET /v1/organizations/analytics/usage` in the Usage and Cost Analytics API.